Lucía is debugging a request that the Anthropic Python SDK sends through Bedrock. She enabled a beta feature, and when she inspects the outgoing request body she finds a field there that she never wrote, spelled with an underscore.

That field is expected. The CLAUDE.md guide in anthropics/anthropic-sdk-python notes that Bedrock copies the `anthropic-beta` header value into the body as `anthropic_beta`. The spellings differ: the header name has a hyphen, and the body field has an underscore.

The value itself follows the SDK's general rule for betas. A method for a beta API adds that API's `anthropic-beta` value by default, joined with the caller's `betas`, and the caller's `extra_headers` override it. What Lucía sees under `anthropic_beta` in the body is the copy of that header value.